A support assistant built on Claude can be either promptable or non-promptable, the two classifications that Claude Platform assigns by what end customers can do. It is non-promptable if it answers only from the developer's help content and declines everything else. It is promptable if end customers can also have it write code or an essay. The product name stays the same in both cases, while the classification changes with its scope.